A search for `CLAUDE_OPUS_5_6` across a weather app company's repositories finds the Java, PHP and Ruby services but misses the Rust one, although all four are supposed to ask the same model for forecast summaries. The developer doing the audit suspects the Rust service uses something else.

It uses the same model under a different spelling. The Claude API quickstarts in these languages select `claude-opus-5-6` with a constant from the Anthropic SDK, and the casing varies:

- Java: `Model.CLAUDE_OPUS_5_6`
- PHP: `Model::CLAUDE_OPUS_5_6`
- Ruby: `Anthropic::Model::CLAUDE_OPUS_5_6`
- Rust: `Model::ClaudeOpus5_6`

Java, PHP and Ruby share the upper-case name with underscores and differ in the prefix. Rust writes it in PascalCase, with each word capitalized and joined, and passes it to the request builder:

```rust
MessageCreateParams::builder()
    .model(Model::ClaudeOpus5_6)
```

Adding `ClaudeOpus5_6` to the search brings up the Rust service.